**Decision guide: background sessions, agent view, agent teams or the advisor in Claude Code**

Four Claude Code features go beyond one session in one open terminal. They meet different needs and differ in maturity.

**You want to walk away while work continues.** Use a background session, which keeps running without a terminal attached until you return. Run `claude --bg` to start one, or type `/background` to send the session you are in to the background.

**You have several of these running and need to know which ones are waiting.** Use agent view. The command `claude agents` opens a screen where you start background sessions and see which of them need your input. Agent view is in research preview.

**You want sessions that coordinate with each other.** Use agent teams. A team consists of multiple independent Claude Code sessions, called teammates, with a team lead coordinating them. Teammates send messages to each other, and you can interact directly with any one of them. Agent teams are experimental and disabled by default, so you must enable them before use.

**You want a second opinion before Claude commits to an approach.** That is the job of the advisor, a second and typically stronger model that Claude consults at key moments in a task. The advisor is deprecated and turns off starting in January 2027, which makes it a poor basis for a workflow meant to last beyond that date.

To tell the last two apart, note that a teammate is a whole Claude Code session, while the advisor is a model that Claude consults.